The Framer plugin for Claude gives users two choices after work has been done on a Framer website. They can keep iterating with their agent in the chat, or they can open Framer to review and refine the result in the visual editor. Publishing also has two routes: when ready, users publish the changes themselves or ask the agent to publish them.